A volunteer who maintains software for a community library wants to publish a Claude Code plugin that talks to the catalogue system. Before release he wants a list of safe habits for handling the access token.

The plugin-dev toolkit in anthropics/claude-plugins-official includes an authentication reference for MCP (Model Context Protocol) servers, and it recommends six practices. Tokens should be referenced through environment variables, which each user sets in their own shell:

```json
{
  "headers": {
    "Authorization": "Bearer ${API_TOKEN}"
  }
}
```

The required variables belong in the plugin's README. Connections should always use HTTPS or WSS. The developer should implement token rotation and store tokens securely in environment variables rather than in files. When OAuth is available, it should handle authentication, since Claude Code runs that flow automatically for SSE and HTTP servers.